**Spend cap, Monthly spend limit and default cap compared**

Linked billing (Claude Platform, beta) involves three similar settings:

| Setting | Scope |
| --- | --- |
| App's spend cap | What one app can bill the customer each month, in US dollars; the approval page labels it a monthly spend limit |
| Organization's **Monthly spend limit** | All of the organization's usage; set under Spend limits (https://platform.claude.com/spending/spend-limits) |
| Default cap | Each linked app with no cap of its own, applied in full |

Nothing requires the first to stay below the second: an app's cap can exceed the organization's limit.